**Keeping a numeric setting between 1 and 10000000**

A number read from a Claude Code plugin's `.claude/plugin-name.local.md` frontmatter can be wrong in two ways: it may not be a number at all, or it may fall outside the accepted bounds. The first problem is caught by matching against `^[0-9]+$` with `=~`. The second is caught afterwards by `[[ $MAX_SIZE -lt 1 ]] || [[ $MAX_SIZE -gt 10000000 ]]`. Each failure writes a message to stderr and runs `exit 1`. The bounds of 1 to 10000000 belong to the sample `max_size` field in plugin-dev's plugin-settings parsing guide.